**Q: I'm writing a typed wrapper around agent creation. Apart from the ID, type, timestamps and version, which fields should I expect on the agent that the Claude API returns?**

The sample 200 response of Create Agent (`POST /v1/agents`, Managed Agents beta, which requires `anthropic-beta: managed-agents-2026-04-01`) contains ten more top-level fields: `name`, `description`, `system`, `metadata`, `model`, `multiagent`, `tools`, `skills`, `mcp_servers` and `execution_identity`.

In that sample, `name`, `description` and `system` are strings, `metadata` and `model` are objects, and `tools`, `skills` and `mcp_servers` are arrays. `multiagent` appears as `null`, so allow for that value in your types. The `execution_identity` field is an object with a `type`:

```json
"execution_identity": {
  "type": "service_account"
}
```